**When user feedback and usage data disagree**

*Customers keep saying one of our features is slow, but engineering's logs show quick response times on average. Can Claude help work out what's going on?*

Put both kinds of evidence in front of it. Feedback tells you what users say, while usage data tells you what they do, and the strongest insights come from connecting the two. Upload your feedback analysis to a Claude Project along with your usage analytics, then ask about the discrepancy directly:

```
Users complain about Feature X being slow, but our logs show it averages a fast response time. What's actually happening?
```

With the complaints and the quantitative data together in the Project, Claude can investigate the gap using both.